**Is there a skill for this file format?**

A developer planning a document feature on the Claude API may not know which Agent Skills exist. These are the packages of instructions and files that Claude loads for a particular kind of task. The API can answer the question itself, since one endpoint lists the available skills. No beta header has to be added to the call, which is `GET /v1/skills`.